**Symptoms that point to thinking settings**

Hard questions come back with shallow replies. Routine requests are billed for more reasoning than they require. Users watch a long agent task and have no idea what it is doing. A developer needs to know the path Claude took to a conclusion. In a Claude API application, each of these problems points to the same place: the settings for thinking, the reasoning work Claude does ahead of its answer.